**Answering company questions once across legal plugins**

So that company questions aren't repeated in each legal plugin, the first setup saves the answers to a shared file. When commercial-legal is the first claude-for-legal plugin a user sets up, its cold-start-interview skill asks the questions, follows `references/company-profile-template.md`, and says: "I've saved your company profile — the other legal plugins will read it and skip these questions." When the file already exists, a one-line confirmation replaces the questions, provided the user confirms. In Anthropic's claude-for-legal, that file is `~/.claude/plugins/config/claude-for-legal/company-profile.md`.